**Q: Which columns does Claude start with for the operating numbers when it uses the comps-analysis skill?**

Seven core columns open the Operating Statistics & Financial Metrics part of the sheet, according to the comps-analysis skill in Anthropic's anthropics/financial-services repository:

1. **Company:** names with consistent formatting.
2. **Revenue:** the size metric, which can be LTM (last twelve months), quarterly or annual depending on context.
3. **Revenue Growth:** year-over-year percentage change.
4. **Gross Profit:** revenue minus cost of goods sold.
5. **Gross Margin:** gross profit divided by revenue, showing fundamental profitability.
6. **EBITDA:** earnings before interest, tax, depreciation and amortization.
7. **EBITDA Margin:** EBITDA divided by revenue, showing operating efficiency.

Optional columns can be added to this starting set based on industry or purpose.